**Questions and Answers: How the Tripadvisor Plugin Handles Places and Hotels**

**What is the Tripadvisor plugin?**
It is a server listed in the Claude marketplace that provides tools to query Tripadvisor hotels data. The listing presents it as a way for users to find a hotel based on Tripadvisor reviews.

**What do its tools work on?**
They operate on specific Tripadvisor IDs. The listing mentions two kinds: location IDs and hotel IDs.

**What should happen to those IDs as a conversation continues?**
The listing says that follow-up requests should re-use them. The reason it gives is accuracy in refining results. If a user asks a second question about a hotel already under discussion, the new request should carry that hotel's ID.

**What if a user names a place that could mean several locations?**
The listing treats an ambiguous location name as an edge case that the model must handle. Its example is "Springfield". The instruction is to seek clarification from the user, and the order is part of the instruction: the question comes before the search is executed.

**How do the two instructions fit together?**
They apply at different points. Clarifying an ambiguous name settles which place is meant before a hotel search runs. Re-using location or hotel IDs applies afterward, when the user returns with further requests about the same place or property.